**White or near-black backdrop behind a widget in Claude**

A solid backdrop behind an MCP App, white in light mode or near-black in dark mode, can come from the browser. It appears when the iframe document and the embedding page differ in `color-scheme`. Declaring both light and dark lets the widget adopt the host's current mode, which removes the opaque canvas and allows the `light-dark()` CSS values in Claude's tokens to resolve properly. The declaration is a meta tag in the document head:

```html
<meta name="color-scheme" content="light dark" />
```